**I'm trying to reproduce a Claude Sonnet 5 cost-per-task number from Anthropic's cost-optimization benchmarks using token counts. What do I multiply by?**

Use $2 USD per million input tokens and $10 USD per million output tokens, which are the rates Anthropic applied to Claude Sonnet 5 in those benchmarks. At those rates, a task with 500,000 input tokens and 50,000 output tokens works out to $1.00 for input plus $0.50 for output, or $1.50 in total. That example assumes no prompt caching. Cache reads have their own price, which differs by model, so don't borrow another model's cache-read figure. Other models in the benchmarks are priced, unless noted, at the list prices in effect when each benchmark ran.